One rule for quitting does not cover every way of making a Claude app cheaper against an eval. Someone editing prompts watches for two variants in a row that cannot beat the current best by more than eval noise, and quits by roughly 3-4 rounds per model regardless. Someone lowering effort halts inside the noise band. Someone comparing model and effort pairings finishes once nothing unprobed projects below the incumbent's cost and the extension trigger is quiet. These are the stopping rules for prompt rounds, effort and the model×effort walk.